Before a fourth round of content is written for a stubborn failure bucket in `/claude-api hillclimb`, that bucket's rubric deserves another reading. Three rounds of correct-looking additions to the Claude-powered app with no movement suggest that the grading may be at fault, through a rubric subtly wrong for the feature or a canonical answer gone stale. No implausible score jump will announce this. A feature that stays put regardless of added content is how mid-run grader drift shows itself.